Choices that an admin has already saved survive the removal of the limit on 11 Microsoft 365 write tools in Claude, which Anthropic plans on or after December 9, 2026 for Team and Enterprise organizations that added the connector before November 9, 2026 and haven't enabled HIPAA. A tool marked Blocked remains so, as do the tools of a fully blocked connector. A default restriction of No restriction doesn't count as an individual choice, so each of the 11 tools left unset moves to Needs approval.